**Q: Our team talks to customers all day through Quo, and I suspect we're letting some business slip away without noticing. Am I right that once it's hooked up to Claude I can just ask questions about those conversations?**

Yes. According to Quo's listing in the Claude marketplace, once you connect the Quo business phone system, you can ask Claude questions about your customer interactions. The listing names two things those questions can uncover: patterns in what customers are saying, and where opportunities may be lost. The second matches your concern about business slipping away. The interactions Claude has access to through the connection span calls, text messages, and contacts, and the listing offers "Why are we losing deals?" as one example question.